Longer sessions spent on real business problems, worked through out loud rather than in text, became a pattern among people talking to Claude in 2026, according to Anthropic. In its July 23, 2026 announcement, the company said that this shift away from only asking quick questions came after a feature it had added to Claude's voice mode earlier that year: hands-free conversation.